**Getting delegated work going again**

A usage limit or a repeated server error can stop a task that Claude handed off in Claude Code before that task is complete. The first step is to wait for the API error that caused the stop to clear. After that, tell Claude which path you want: it can attempt the task again, which is a retry, or it can resume the subagent whose run ended on the error.